Moving from the Anthropic-managed to the Google-managed version of Claude Models on Google Cloud means rewriting the URL, headers, and body of cURL requests. Python SDK code needs less: Messages API calls carry over, apart from model IDs and features the destination lacks, and the import and client creation change.

```python
# Anthropic managed
from anthropic import AnthropicGoogleCloud

client = AnthropicGoogleCloud()
```

```python
# Google managed, global endpoint
from anthropic import AnthropicVertex

project_id = "MY_PROJECT_ID"
region = "global"

client = AnthropicVertex(project_id=project_id, region=region)
```

Substitute your own project ID for `MY_PROJECT_ID`. The class to adopt is `AnthropicVertex`.